Hunting for defects across more material than a context window holds requires dividing it and assigning a session or subagent to every part. Who should handle the parts? On Anthropic's internal defect-search benchmark, separate Claude Opus 5.5 sessions at default effort set the reference, and delegation roughly matched their score at about a third lower cost. The delegating setup was Claude Opus 5.5 orchestrating Claude Sonnet 5.5 subagents. Giving the orchestrator seat to Claude Fable 5.2 added 19% to the cost and left the score about where it was.